**`plugins` and `plugin_errors` in `system/init`**

`plugins` and `plugin_errors` are two array fields on the `system/init` event, which Claude Code emits in the `stream-json` output of a `claude -p` run. `plugins` holds the plugins that loaded successfully, each with `name` and `path`. `plugin_errors` holds load-time errors, each with `plugin`, `type`, and `message`. Those errors include unsatisfied dependency versions and `--plugin-dir` load failures such as a missing path or an invalid archive. With no errors, the `plugin_errors` key is omitted. A CI job can read both fields to fail when a plugin didn't load.